**Code review: an offboarding script for the Claude Admin API (Python SDK)**

The Admin API manages a Claude Console organization's members, invites, workspaces and API keys. This script was submitted to automate offboarding:

```python
client = anthropic.Anthropic()

try:
    client.organization.users.remove("user_01WxYzAbCdEfGhJkMnPqRsTu")
except Exception:
    pass

print("offboarded")
```

**Blocking: the failure is hidden.** A removal request that fails leaves the access in place, yet this script prints "offboarded" regardless. Every request that takes access away needs a check that it succeeded.

**Suggestion: log the target organization.** `client.organization.retrieve()` calls `/v1/organizations/me`, which returns the organization that owns the calling credential, with `id`, `type` and `name`.

Revised version, with the exception no longer swallowed:

```python
client = anthropic.Anthropic()

organization = client.organization.retrieve()
print(f"organization: {organization.name} ({organization.id})")

removed_user = client.organization.users.remove("user_01WxYzAbCdEfGhJkMnPqRsTu")
print(f"removed: {removed_user.id}")
```

To run it in a Claude Console organization, set `ANTHROPIC_AUTH_TOKEN` to an `org:admin` access token and unset `ANTHROPIC_API_KEY`. The SDK sends the API key when both are set.

**Follow-up work.** Offboarding handles one person, so pair it with recurring upkeep. Audit member roles and permissions on a regular basis, delete pending invites that are no longer needed, and archive workspaces that nobody uses. For API keys, watch usage, review each key's `expires_at` value, and rotate keys periodically. Meaningful names and descriptions on workspaces and keys are recommended as well.